**Q: TypeScript MCP server, destructive tool, want a confirmation form first. Pattern?**

The `build-mcp-server` skill in Anthropic's `mcp-server-dev` plugin gives a canonical pattern using elicitation, MCP's mid-tool-call user form. Inside the tool handler, read `server.getClientCapabilities()` and test `caps?.elicitation`. If it is present, call `server.elicitInput()` with `mode: "form"`, a `message` and an object `requestedSchema`. Act only when `r.action === "accept"` and the expected field in `r.content` is true.

```typescript
const caps = server.getClientCapabilities();
if (caps?.elicitation) {
  const r = await server.elicitInput({
    mode: "form",
    message: "Delete all items? This cannot be undone.",
    requestedSchema: {
      type: "object",
      properties: { confirm: { type: "boolean", title: "Confirm deletion" } },
      required: ["confirm"],
    },
  });
  if (r.action === "accept" && r.content?.confirm) {
    await deleteAll();
    return { content: [{ type: "text", text: "Deleted." }] };
  }
  return { content: [{ type: "text", text: "Cancelled." }] };
}
```

After this block, add fallback text for clients without the capability.